Lab technicians at a biotech company report that a sample-logging workflow has vanished from Claude, yet the scientist who built it still sees it. She had shared it company-wide some time ago.

The explanation is the Publishing setting, which controls user submissions to the library in Claude Team and Enterprise organizations. Skills that users shared with everyone under the older "Share with organization" setting are hidden while Publishing is off, except from their authors.

An owner can bring the skill back by opening Organization settings > Plugins & skills, selecting the "Policy" tab, and switching Publishing to "Requires review" or "Open". Those organization-wide shares then become visible to everyone again without going through review, even under "Requires review". A skill that failed a security scan stays blocked after the switch.